A bank's endpoint team runs Microsoft Entra ID with Conditional Access rules on devices and token protection. Its Windows and Mac users need to reach Claude models on Google Cloud with their corporate identity under those rules.

Claude Desktop on 3P with Google Cloud's Agent Platform (formerly Vertex AI) can run Workforce Identity sign-in through the operating system's identity broker instead of the browser. The team sets `inferenceVertexWorkforceAuthFlow` (since version 1.25927.0) to `broker`. The app then uses Web Account Manager on Windows or Company Portal on macOS, which can satisfy Conditional Access device and token-protection policies.

Broker sign-in does not work on Linux, and it needs Microsoft Entra ID. The `issuer` in `inferenceVertexWorkforceOidc` must be:

```
https://login.microsoftonline.com/{tenant-id}/v2.0
```

The team also adds the broker's redirect URIs to the Entra ID application registration; no loopback redirect URI is needed.